**We're moving our Claude workload from Anthropic's API to Microsoft Foundry, and maybe Bedrock later. Will we lose the ability to run without thinking?**

You won't. Turning off thinking, which makes Claude answer with no reasoning first, is a stable feature on all of these platforms:

- Claude API
- Amazon Bedrock, including bedrock-runtime
- Claude Platform on AWS
- Claude Models on Google Cloud, both Anthropic managed and Google managed
- Microsoft Foundry

The model rules are the same on each. Claude Sonnet 5.5 takes `between_tools` as its `thinking.type`, and Claude Haiku 5.5 and Claude Opus 5 take `disabled`, each at `high` effort or lower. It works through the Messages API only, not Managed Agents, and only on models that allow it.